`openTelemetry` is a constructor argument of `Anthropic\Client`, the client of the Anthropic PHP SDK. Given an array, it configures OpenTelemetry tracing for that client's Claude API calls. Its `tracerProvider` key takes a tracer provider object and makes the client use that specific provider. In this example, `$tracerProvider` is an OpenTelemetry `TracerProvider` created earlier in the program.

```php
use Anthropic\Client;

$client = new Client(
    openTelemetry: ['tracerProvider' => $tracerProvider],
);
```